**`stop_details.resumption` in Message Batch results**

`resumption`, found in the `stop_details` of a message, shows whether a Claude batch request paused under Resumable Messages (beta header `resumption-2026-10-08`). Check it on the message of each `succeeded` result after the batch ends. When the field is present and its `type` is `available`, the request paused, and `token` contains the resumption token used to continue the turn. The Java and PHP SDKs spell the parent field `stopDetails`. The C# and Go SDKs use `StopDetails`, `Resumption` and `Token`.